**Can you show a Claude Code deploy skill that Claude won't trigger by itself? And what happens if it tries?**

Here is the `SKILL.md`:

```yaml
---
name: deploy
description: Deploy the application to production
disable-model-invocation: true
---

Deploy $ARGUMENTS to production:

1. Run the test suite
2. Build the application
3. Push to the deployment target
4. Verify the deployment succeeded
```

The line `disable-model-invocation: true` prevents Claude from running the skill automatically, and `$ARGUMENTS` expands to the arguments passed when the skill is invoked. Should Claude attempt to run it when your message doesn't contain `/deploy` as a separate word with no punctuation attached, Claude Code blocks the call. When you want a deployment, run `/deploy` yourself.